**How does the Commercial Legal plugin decide who should approve a contract issue?**

It uses a component called escalation-flagger. In the Commercial Legal plugin for Claude, escalation-flagger routes a contract issue to the right approver according to the escalation matrix, which lives in this file:

```
~/.claude/plugins/config/claude-for-legal/commercial-legal/CLAUDE.md
```

The choice of approver therefore follows the matrix in that `CLAUDE.md` file. Routing is the first half of the job. After identifying the approver, escalation-flagger also drafts the ask, meaning the request that goes to that person about the issue.